**Glossary: terms for Anthropic's agent architecture**

**"Tokens in, tokens out."** Anthropic's phrase for the Claude API as it opened to developers in 2023, when it was kept simple on purpose. Claude returned a completion for each prompt, and everything around that exchange, including the harness and infrastructure, was built by the developer.

**API contract.** The rule that held steady while the Claude API gained features over the years: a single request yields a single model turn, after which the application chooses the next step. This was long sufficient for single-turn work such as summarizing a document, classifying a support ticket or rewriting a block of text.

**Claude Code.** Anthropic's agentic coding tool, launched in 2025, through which Claude interacts directly with a codebase.

**Harness.** The machinery that makes a model act as an agent. Claude Code contained Anthropic's own version, made up of the loop, tool execution, subagents, context management and rich capabilities that made it effective.

**"The brain" and "the hands."** Anthropic's image for what Claude Managed Agents, its suite of APIs for production-grade agents, decouples: the harness that calls Claude runs separately from the sandbox.

**Sandbox.** The place where code executes in Claude Managed Agents. Under the decoupled design it stays far away from the user's credentials, and Claude can begin reasoning before any container exists.

**Session.** In Claude Managed Agents, the append-only log that links harness and sandbox. It records every model call, tool call and result, and a whole run can be reconstructed from it at any point.